A slide deck that should have been refused landed in a claude.ai chat without complaint, and the developer at a sports equipment brand has no idea where to begin. The organization uses the beta file checks in Inference hooks, the Claude Enterprise feature that gates Claude on verdicts from its AI security server, and believes it is enforcing.

Six things deserve a look:

* **Recent errors**.
* The server's own rules.
* **Enforce verdicts**, since no check is sent while it's off.
* **Mode**, since **Shadow mode** blocks nothing on a deny.
* **Requests inspected (%)**, since files outside the sampled share proceed without inspection.
* **Who is inspected**.

Once the cause is corrected, the developer allows about a minute, uploads the deck again, and confirms both the refusal and the deny in the server's records.